Names and ticker symbols are mapped automatically, with no lookups, by a feature called entity resolution. A second feature puts a user's private documents into the same search as the public corpus and cites them in the same manner. Both capabilities are stated in the Claude marketplace listing for the financial research service Bigdata.com.